**From a question about Paris weather to the follow-up request**

A user asks for the weather in Paris, and Claude responds with a call to your `get_weather` tool. Your program reads the call's `id`, `name` and `input`, runs its own weather function, and sends the output back in a new Messages API request. In the Python SDK, that request's history looks like this, where `response` is the first reply and `tool_results` holds one `tool_result` per `tool_use` block:

```python
messages = [
    {"role": "user", "content": "What's the weather in Paris?"},
    {"role": "assistant", "content": response.content},
    {"role": "user", "content": tool_results},
]
```

The `assistant` content goes back unchanged. These steps form the client tool loop.